`qa_historical_equity_price` is called by the `/research-equity` command to assess a stock's price performance. The command belongs to the partner-built LSEG Financial Analytics Plugin in Anthropic's financial-services repository, and it requests one year (1Y) of history from the tool. Using that history, it computes four figures: the year-to-date (YTD) return, the 1Y return, the 52-week range and beta.